An engineer at a restaurant chain is connecting the menu-management MCP server to claude.ai. His signature check prints two `Verified` lines and stops, and he wonders whether two out of three is enough.

For an MCP tunnel release in Claude Enterprise, fewer than three means he doesn't deploy, and he looks up the fix under Verification fails. Three lines cover the chart, the gateway image and the client image. With all three, he deploys by those digests, copying the release to a private registry if he uses one. The check needs cosign 3 or later and digests from the MCP tunnel releases page:

```bash
(
  set -- \
    --certificate-identity-regexp '^https://github\.com/anthropics/(mcp-gateway|tunnel)/\.github/workflows/publish\.yml@refs/heads/main$' \
    --certificate-oidc-issuer https://token.actions.githubusercontent.com
  for REF in \
    us-docker.pkg.dev/anthropic-public-registry/charts/tunnel@<chart-digest> \
    us-docker.pkg.dev/anthropic-public-registry/images/tunnel-gateway@<gateway-digest> \
    us-docker.pkg.dev/anthropic-public-registry/images/tunnel-client@<client-digest>
  do
    cosign verify "$@" "$REF" > /dev/null &&
      cosign verify-attestation --type slsaprovenance1 "$@" "$REF" > /dev/null &&
      echo "Verified $REF" || exit 1
  done
)
```